Why would a tunnel proxy on Kubernetes report that an upstream MCP server's address is not private? With MCP tunnels on Claude Platform, in research preview, one cause is a managed distribution that places Service addresses outside RFC1918, which leads to `IP validation failed: <ip> is not a private address`. This command reveals a sample address:

```bash
kubectl get svc kubernetes -n default -o jsonpath='{.spec.clusterIP}'
```

If it falls outside the private ranges, find the cluster's Service CIDR. Enter it in `upstream.allowed_ips` together with whichever private ranges other upstream servers rely on, because setting that list overrides the default.